Readers of a hillclimb eval report sometimes need a caution attached to one version, for example when its prompt appears to echo a test case. The renderer supports this with a WARNING badge and a tooltip. To trigger them, add an object of the form `{ note: string }` to that version's `Variant` entry in the hillclimb/v2 `state.json`, under the optional key `suspicious`.

```json
{
  "id": "v3",
  "suspicious": { "note": "Prompt may echo a test case." }
}
```